**Logging Claude Code prompts without logging responses**

Enabling prompt content in Claude Code's OpenTelemetry export with `OTEL_LOG_USER_PROMPTS=1` has a side effect: assistant response text on `claude_code.assistant_response` events is exported too, as long as the response variable has no value. To export prompts while responses remain `<REDACTED>`, give that variable an explicit zero rather than leaving it unset. The setting to add is `OTEL_LOG_ASSISTANT_RESPONSES=0`.

```bash
export OTEL_LOG_ASSISTANT_RESPONSES=0
export OTEL_LOG_USER_PROMPTS=1
claude
```